**`plugin_ids_incomplete`**

`plugin_ids_incomplete`, on the Claude Compliance API's `ccr_agent_proxy_profile_updated` activity (`GET /v1/compliance/activities`), shows whether `plugin_ids_added` or `plugin_ids_removed` may omit plugins changed on a Claude Code agent proxy profile. The causes are a capped list, a changed entry that was not a plugin identifier, plugins added automatically when a credential was connected, a change that could not be determined, or both lists left empty because the organization uses customer-managed encryption keys (or that is not known). It is false when the update did not set plugins. Events recorded before these fields existed lack it.